**The setup step that you shouldn't expect to undo**

One action in setting up customer-owned storage for Enterprise Frontier Safeguards (beta) deserves a pause, because its result should be regarded as permanent. Console users reach it when they choose a bucket for a workspace, so they first check which organization is open in the Claude Console. Admin API users reach it with their first attach that succeeds, so they first check which organization their key or token belongs to. That attach commits the bucket along with its name, KMS key, and IAM roles. The outcome in both cases is the bucket's tie to that organization.